Tomás is adding a "cancel job" button to the internal dashboard of a translation agency. The jobs run as Claude agents on the agency's own hardware, and he needs to know which identifiers the button must carry.

The beta Stop Work endpoint of the Claude API needs exactly two, and both go in the URL path as strings. The first, `environment_id`, names the self-hosted environment. The second, `work_id`, names the work item, meaning the unit of work to be stopped. His handler fills them into this path and sends a POST:

```
/v1/environments/{environment_id}/work/{work_id}/stop
```

Neither identifier belongs in the JSON body, whose only parameter is the optional boolean `force`. Tomás therefore stores both values with each dashboard row so the button can build the address.